**How Claude Code finds the login service for a remote MCP server**

Priya has written an inventory server for her warehouse team and put it behind her company's OAuth login. She wonders whether every colleague must tell Claude Code by hand where the login service lives.

Normally they don't. When Claude Code connects to a remote Model Context Protocol (MCP) server, it discovers the OAuth metadata itself, in two steps:

1. It checks RFC 9728 Protected Resource Metadata at `/.well-known/oauth-protected-resource`.
2. It then falls back to RFC 8414 authorization server metadata at `/.well-known/oauth-authorization-server`.

Priya's server being home-built makes no difference. A custom server that returns a `WWW-Authenticate` header pointing to its authorization server gets the same automatic discovery as any other remote server. If she sends that header, her colleagues add the server, run `/mcp` in Claude Code and follow the browser login.